**curl example for Get file metadata**

Get file metadata in the Claude Compliance API can be called from a shell with curl. The command places the file's tagged ID in the URL through `$CLAUDE_FILE_ID`, sends `anthropic-version: 2026-10-21`, and passes the key held in `$ANTHROPIC_COMPLIANCE_API_KEY` as a bearer token in the `Authorization` header. The response describes the file and does not contain its bytes.

```bash
curl https://api.anthropic.com/v1/compliance/apps/chats/files/$CLAUDE_FILE_ID \
    -H 'anthropic-version: 2026-10-21' \
    -H "Authorization: Bearer $ANTHROPIC_COMPLIANCE_API_KEY"
```